**Scheduling the work: what to do before the switch to Claude Opus 5.6, and what must wait**

Claude Opus 5.6 applies a prefix check to resent thinking blocks: the `system` prompt, `tools`, and earlier messages must be unchanged, or the Messages API returns a 400 error by default. How much preparation can happen early depends on the model in production now.

**At the start.** If a product such as the Claude Agent SDK keeps the conversation history, establish whether the check affects it.

**Before the switch, where possible.** Replace mid-conversation edits of `system` with an appended `role: "system"` message. The pattern is append-only, preserves prompt cache hits, and requires a supported platform. Claude Opus 4.7, 4.6, 4.5, 4.1, and Claude Sonnet 5 lack support for these messages, so teams on those models ship this change together with the new model ID.

**Testing.** Teams on Claude Opus 5.5 can run the prefix check test there first, knowing it skips MCP tool lists and progress updates (`thinking` blocks that hold text between tool calls). The full run belongs on Claude Opus 5.6. Quiet production logs are weak evidence: Claude Opus 5.5 and Claude Sonnet 5.5 might accept edited history, and Claude Opus 5, 4.8, 4.7, 4.6, 4.5, 4.1, and Claude Sonnet 5 perform no check.

**On switch day.** Conversations from Claude Opus 5.5, Claude Sonnet 5.5, or Claude Sonnet 5.6 have their pre-switch blocks checked; Claude Sonnet 5.6 shares the rule, and earlier turns stay fixed across the change. Conversations from the non-checking models fail on an edit only if they already contain blocks from a model with preserved thinking, such as Claude Opus 5.6.